**State is collected even after refused and failed calls**

A refused call or a failed call still triggers a state report, just as a successful one does, because the SDK asks the driver for state after every call that returns a result. The answer has two parts: all open tabs, and `state_changes` since the previous report. Changes include tabs that opened, download events, a `BetaNavigationRefused` for each navigation your request hook blocked, and a `BetaDialogDismissed` for each native dialog the driver dismissed. In Anthropic's beta browser toolset, you supply this through `_browser_state` in Python or `browserState` in TypeScript.